**Four assumptions to drop before your first Claude Managed Agents project**

**Assumption: using Managed Agents means provisioning machines for the agent's code.**
Cloud sandboxes cover this. They are isolated Linux containers on Anthropic-managed infrastructure in which a session's tools and code run. Self-hosted sandboxes are the alternative for running tool calls on your own infrastructure.

**Assumption: a self-hosted sandbox brings everything in-house.**
It brings over the execution of tool calls and nothing more, and Claude stays on Anthropic's side. The offering that places the complete service on your infrastructure has a similar name, Self-hosted Claude Managed Agents. With that choice you take on four things: the API, the agent loop, the storage and the sandboxes.

**Assumption: calling an OAuth-protected MCP server always means keeping a secret somewhere.**
Workload authorization grants avoid that when the agent calls the server as itself. They are short-lived signed grants, listed under vaults (the stores of per-user credentials for third-party services), and they leave you no secret to store.

**Assumption: you need your own interface to try an agent or inspect a run.**
The Claude Console has both. In the Console agent builder you create, configure and test agents visually. The session viewer, plus per-session usage totals, lets you see what an agent did and what it used.

| If you want to… | Use |
| :-- | :-- |
| Avoid hosting a sandbox | Cloud sandboxes |
| Host tool execution only | Self-hosted sandboxes |
| Host the whole service | Self-hosted Claude Managed Agents |